A `redacted_thinking` block, which holds encrypted data for reasoning redacted for safety, streams differently from a `thinking` block in the Claude API. It arrives whole in its `content_block_start` event, and an estimated token count can follow it. A `thinking` block opens empty and is filled by later deltas:

```sse
event: content_block_start
data: {"type":"content_block_start","index":0,"content_block":{"type":"thinking","thinking":"","signature":""}}
```